**A numbered list of file changes that waits for approval**

Suppose a developer asks for an auth module refactor and receives a numbered list naming each file to be modified along with its intended change, while the files themselves stay untouched. The developer can accept that list unchanged or adjust it, for instance by replying "don't touch the logout route," and editing starts only after approval. This is how Claude Code, the coding agent from Anthropic, behaves in plan mode, reached by pressing **Shift+Tab** until the indicator reads "plan."